After a fallback sends a Claude API conversation from one model to another, some earlier thinking blocks may go unused even though no message was edited. The switch does not count as an edit, because the preserved-thinking prefix check (is the conversation before the block unchanged?) leaves `model` out of its comparison. A separate model check handles it instead. That check has no error setting, so a block the current model cannot read is dropped, not rejected. Its report is `model_binding_mismatch`.